Claude Opus 4.8 has strong design instincts and a consistent default house style. Backgrounds are warm cream or off-white, at about `#F4F1EA`. Display type is serif, with Georgia, Fraunces, and Playfair as the named faces. The style also uses italic word-accents and a terracotta or amber accent color. This default appears in both slide decks and web UIs.